**Choosing access for teammates on a shared Claude artifact**

An artifact in Claude is an item built from a chat, such as a doc or a task tracker. When a doc is ready to share, you add teammates from your organization and decide how much access each one has, from viewing and commenting up to updating and editing. Access is set for each person, so one team can hold a mix of levels. What you can make and share depends on your plan.

**The person only needs to read the doc.** Give viewing access, which is the low end of the range.

**The person should leave feedback on a tracker.** No change is needed. On a shared artifact such as a tracker, anyone you add starts as a commenter by default.

**The person needs to check off tasks or enter information, but should not change the tracker itself.** Make them a contributor. This role separates using the tracker from altering it: a contributor can mark a task done or fill in information, and cannot change the tracker. Because the default is commenter, you have to choose the contributor role for these teammates.

**The person will update and edit the doc.** Give editing access, which is the top of the range that runs from viewer to editor.

**The person should reach the artifact through a link.** Claude also lets you share links to view and edit an artifact directly on the artifact's own webpage.